Adspirer Marketing Analytics & Attribution, a read-only plugin in the Claude marketplace, includes conversion-funnel diagnosis. According to its listing, the diagnosis proceeds in a set order, tracking → traffic → conversion → spend, and "it stops at the first broken step instead of guessing". Tracking therefore comes first in the sequence and spend comes last.